**The `inline-tools-2026-09-15` and `mcp-client` headers for adding an MCP server mid-conversation**

The beta header `inline-tools-2026-09-15`, paired with one `mcp-client` header, lets a Claude Messages API request add an MCP connector server partway through a conversation. The second header is either `mcp-client-2026-09-15` or `mcp-client-2026-11-21`. A request carries only one of those two, and you should check that your platform accepts the one you pick. The capability is in beta. In the Python SDK, the pair goes in the `betas` argument of `client.beta.messages.create`:

```python
betas=["inline-tools-2026-09-15", "mcp-client-2026-09-15"]
```